# Test plan: confirming where fetchable URLs come from

This plan exercises the Claude Managed Agents (beta) rule that `web_fetch` opens only URLs that have already appeared in the session. Use a fresh session and a new URL for each case, on a host that the tool's `allowed_domains` and the environment's network settings permit.

| Case | Where the URL is placed | Expected |
| --- | --- | --- |
| 1 | A user message, or relayed end-user text within one | Can open |
| 2 | A user message, written as `example.com/docs` | Can count without `https://` |
| 3 | A `user.define_outcome` description | Can open |
| 4 | A web search result's address | Can open |
| 5 | Shown in full on a previously fetched non-PDF page | Can open |
| 6 | Behind link words such as "Contact support" | Not always |
| 7 | A directly called custom tool's result | Can open |
| 8 | The same result marked `is_error: true` | Cannot open |
| 9 | `bash` output, an MCP tool result or Claude's own output | Cannot open |

Two further cases need a custom tool that returns its input unchanged.

**Multiagent session.** One agent calls the tool directly with a URL that Claude wrote, then passes the URL to a second agent. A URL from another agent counts only if it arrived through an accepted source. The direct-call result is one, regardless of who wrote its text.

**Async tools.** Here Claude calls custom tools from scripts. The URL does not count at first. It can count once Claude has read that the script ended and has then written the whole URL in a message or later script, even when a script built the input. A result marked `is_error: true` stays excluded.